**Numbers, policies, and deals from a Slack message**

If you want a metric with an explanation, ask Claude "show signup growth by week, and explain the dips discussed above". A policy question can request the document behind the answer: "what's our policy on data retention, and which doc says so?" To learn where a deal stands, send "what's the state of the Acme renewal?" with your own deal's name. Claude Tag offers these as its starter prompts for data questions, answers in the docs, and deal state.